Describing a tool's inputs and implementing its behavior are separate parts of a Claude tool written with the Anthropic C# SDK. The JSON schema goes in `Definition`. The logic goes in a delegate named `Run`, which the beta tool runner invokes once Claude calls that tool. The type that carries both is `BetaRunnableTool`, and each tool is defined as one. A weather tool's delegate looks like this:

```csharp
Run = (toolUse, _) =>
{
    var location = toolUse.Input["location"].GetString();
    return Task.FromResult<BetaToolResultBlockParamContent>(
        $"Weather in {location}: 20°C, sunny"
    );
},
```